**Keeping a migrated agent to the team it already had**

An agent on the old `coordinator` type in Claude Managed Agents (beta) delegated only to agents on its list. After a move to `multiagent_20261001`, it can also invent helpers of its own unless you say otherwise. Preserving the earlier limit takes `subagents.inline_agents: {"type": "disabled"}`. Workflow runs, which execute many agents in phases in the background, are configured separately. If they are on, name the same agents in `workflows.predefined_agents` and set `workflows.inline_agents` to `{"type": "disabled"}` as well.